**What routine should sessions two, three and onward follow in a multi-session Claude build?**

*The first session created my memory files. I'm new to agents and unsure what the later ones should do with them.*

Each later session has an opening step and a closing step. It opens by reading the files that the memory tool keeps under `/memories`, including the progress log and feature checklist. That restores the project state, so Claude doesn't need to explore the code base again or retrace decisions made earlier. Then, before the session ends, it updates the progress log with what was completed and what remains. The closing update gives the next session an accurate starting point. Both steps belong to the memory tool's multisession software development pattern.